Context editing, the feature that selectively clears tool results and thinking blocks from Claude's conversation history, is offered in beta on these platforms: the Claude API, Amazon Bedrock, Amazon Bedrock (bedrock-runtime), Claude Platform on AWS, Claude Models on Google Cloud in both the Anthropic managed and Google managed forms, and Microsoft Foundry. Its status is beta on every one of them.